**Stopping writes to a directory from a Python Agent SDK handler**

Suppose Claude should never write or edit files under `/system/`. In the Python Agent SDK, the async callback passed as `can_use_tool` can compare `tool_name` against `["Write", "Edit"]` and read the path with `input_data.get("file_path", "")`. When both tests match, the callback blocks the call by returning a `PermissionResultDeny`. Keep `Write` and `Edit` out of `allowed_tools`, whose approval happens before the callback runs.

```python
async def custom_permission_handler(tool_name, input_data, context):
    path = input_data.get("file_path", "")
    if tool_name in ["Write", "Edit"] and path.startswith("/system/"):
        return PermissionResultDeny(
            message="System directory write not allowed", interrupt=True
        )
    return PermissionResultAllow(updated_input=input_data)
```